Prompt caching changes the input side of a Claude Managed Agents bill. Take a 1-hour session on Claude Opus 5.6 with 50,000 input tokens, 40,000 of them cache reads, and 15,000 output tokens:

```text
Uncached input  10,000 × $4 / 1,000,000         = $0.04
Cache reads     40,000 × $4 × 0.05 / 1,000,000  = $0.008
Output          15,000 × $20 / 1,000,000        = $0.30
Runtime         1.0 hour × $0.08                = $0.08
Total                                           = $0.428 USD
```

Input would have cost $0.20 uncached. The 0.05 multiplier belongs to Claude Opus 5.6, and other models can differ.